Keeping an agent's effort level while swapping its model for a single Managed Agents (beta) session means stating the level again. If the agent was saved at `max` and the session overrides the model without naming a level, the saved `max` is dropped and the overriding model's default effort level applies. The remedy is an `effort` field inside the `model` override, which sets the level for that session.

```typescript
agent: {
  type: "agent_with_overrides",
  id: "agent_abc123",
  model: { id: "claude-opus-5-5", effort: "max" },
}
```